At a wholesale bakery, the ordering agent's infrastructure is applied from a shared build machine. Months ago somebody added an Amazon Bedrock API key to that machine's startup script. Valid AWS credentials are present too, yet Terraform stops.

The key is the cause. Claude Managed Agents on Amazon Bedrock doesn't accept an Amazon Bedrock API key, so the Anthropic Terraform provider on `platform = "bedrock"` stops whenever `AWS_BEARER_TOKEN_BEDROCK` is set. The variable has to be removed before the run:

```bash
unset AWS_BEARER_TOKEN_BEDROCK
terraform apply
```

On this platform, the provider authenticates by signing each request with AWS credentials. It finds them through the default AWS credential provider chain, or takes them from the AWS profile named in the provider block's `aws_profile` argument. Those credentials must belong to the account given in `aws_account_id`, or the provider stops for that reason as well.